Raj has three dependency questions while working on the Anthropic TypeScript SDK. He would like to pull in a small npm package that runs inside the SDK, he needs type definitions from a second package, and a third package has to be held at or above a patched version.

The CLAUDE.md guide in the anthropic-sdk-typescript repository gives a different answer for each. For the first, it says to use a platform API instead of a new runtime dependency. The second is allowed: a package the SDK imports only for types can be a normal dependency. The third is what the guide calls a security floor. Security floors go under `pnpm.overrides`, scoped to a major version, in this form:

```json
"pkg@N": "^N.x.y"
```

Here `pkg` stands for the package name and `N` for its major version.